**Q: We're on Claude Enterprise with several linked organizations. Do I need to switch on the Compliance API in each one separately?**

No. On Claude Enterprise, one action enables the Compliance API (the `/v1/compliance/*` endpoints) for every linked organization at once, and the person who takes it is the primary owner. If your company uses Centralized Management, the role differs: a parent organization owner enables it. So the practical step is to work out which arrangement you have and then ask the right person, either the primary owner for Claude Enterprise or a parent organization owner under Centralized Management.